In a terminal at a podcast hosting company, an engineer wants one command that proves the new key works and returns nothing except changes to security sign-offs. The Activity Feed of the Claude Platform Compliance API can be filtered down to these Security posture activities with cURL:

```bash
curl --fail-with-body -sS -G \
  "https://api.anthropic.com/v1/compliance/activities" \
  -H "x-api-key: $ANTHROPIC_COMPLIANCE_ACCESS_KEY" \
  -H "anthropic-version: 2026-10-21" \
  --data-urlencode "activity_types[]=org_security_control_attestation_updated" \
  --data-urlencode "created_at.gte=2026-10-20T00:00:00Z" \
  --data-urlencode "order=asc" \
  --data-urlencode "limit=5000"
```

Two headers travel with the call. `x-api-key` holds the Compliance Access Key, which must cover the organization and have the `read:compliance_activities` or `read:org_audit` scope, and `anthropic-version` is `2026-10-21`.

The four query parameters are URL-encoded. `activity_types[]` narrows the feed to the one activity type. `created_at.gte` is the earliest `created_at` that will be read. `order=asc` puts the oldest activities at the front, and `limit` is set to `5000`.